Running an eval should not send actual emails, alter a database or remove files, and a tool that reads external state which has changed in the meantime cannot give reproducible results. When a Claude app's flow hits either problem, the eval stops measuring the downstream effect. It grades the tool calls the model made and the text it wrote, and it can optionally feed back canned tool results. This technique is tool stubbing.